Google Cloud (Anthropic managed) exposes List Agent Versions, a beta Managed Agents endpoint, on `claude.googleapis.com`. The project and the workspace ID go in the URL path, ahead of `/invoke/v1/agents/$AGENT_ID/versions`, and the bearer token comes from `gcloud auth application-default print-access-token`:

```bash
curl https://claude.googleapis.com/v1/projects/$ANTHROPIC_GOOGLE_CLOUD_PROJECT/locations/global/workspaces/$ANTHROPIC_GOOGLE_CLOUD_WORKSPACE_ID/invoke/v1/agents/$AGENT_ID/versions \
    -H 'anthropic-version: 2026-10-21' \
    -H 'anthropic-beta: managed-agents-2026-04-01' \
    -H "Authorization: Bearer $(gcloud auth application-default print-access-token)"
```